Nightly maintenance at Elena's company stops part of a Model Context Protocol (MCP) server. Her shutdown routine just deletes the listeners from memory, and clients keep waiting for change alerts that will never come.

SEP-2575 ("Make MCP Stateless"), a Final proposal created 2025-06-18, requires a visible ending. When a server tears down a `subscriptions/listen` subscription, the long-lived notification channel, it MUST signal this according to the transport. On HTTP it closes the SSE stream. On STDIO it sends `notifications/cancelled` referencing the subscription's request ID, which is the JSON-RPC ID of the original `SubscriptionsListenRequest`. The subscription has no completion result, and a client may hold several at once. Elena's routine should therefore go through every active subscription and close its stream or send its cancellation before dropping it.

Authoritative requirements live in the current MCP specification, because SEP-2575 omits later protocol changes.